Before switching models or lowering effort on Claude Platform because a published comparison favored it, a developer should run the comparison on the tasks the application really handles. Training exposure to public benchmark tasks may have affected the published scores and costs unevenly. For that reason, Anthropic presents the comparisons in its cost and intelligence guide as a guide to be verified against each developer's own work.